An excluded role in Claude Enterprise Inference hooks exempts the members who hold it, provided they are set to **Custom roles**, from AI security server inspection in their interactive sessions. If **Check files** (beta) is on, those members' files also bypass the file check and your organization's size limit. The **Select roles to exclude** selector offers only custom roles your organization created, never built-in ones. Who holds each role is handled on the roles admin page through **Manage roles**.